# Case study: new hires arrive and the seat pool is empty

A consultancy runs Claude Enterprise on a plan with a finite seat pool. A group of analysts and one new IT lead start on Monday, and the operations engineer finds no seats left for them. She works through the Admin API with an Enterprise Admin API key that has `read:members` and `write:members`.

**Finding seats.** She lists invites and sees several still marked `pending`, addressed to candidates who took other jobs. On this kind of plan, each of those invites holds a seat. Waiting for expiry would release the seats, and withdrawing the invites releases them without the wait, so she withdraws them. On a plan with no seat pool this step would have gained nothing, because invites consume nothing there.

**Checking the identity provider.** Before creating invites, she asks what the provider controls, since each kind of control causes a different write to fail:

- Automatic user provisioning, by JIT or SCIM, turns invite creation into a 400.
- Role management, by advanced SSO or advanced SCIM provisioning, turns role updates into a 400.
- Membership management, by SCIM provisioning, turns member removals into a 400.

The consultancy uses none of these, so the invites can be sent through the API.

**Choosing roles.** The analysts are invited as `user`. The IT lead is meant to become a membership admin, which an invite cannot express: the API assigns `user` and `managed` only, at invite time and in later role updates. The administrative role will be given in claude.ai organization settings. From then on, the engineer's scripts will be unable to modify or remove that member.